**Where the API key goes when archiving a session thread at `api.anthropic.com`**

A request that archives a Managed Agents session thread (beta) on the Claude API has to authenticate. In the curl example for the host `api.anthropic.com`, the credential is an API key stored in `ANTHROPIC_API_KEY`, and it travels as a bearer token. The Claude Platform on AWS example uses SigV4 signing instead, and the Google Cloud (Anthropic managed) example uses a `gcloud` access token. For the Claude API version of Archive Session Thread, the header is `Authorization: Bearer $ANTHROPIC_API_KEY`.